Knowing a Claude Tag channel's setting is different from knowing which settings level supplied it, such as the channel itself or its Slack workspace. For each of six settings (`enabled`, `environment_id`, `guest_policy`, `instructions`, `model` and `reply_mode`), the public beta Anthropic Terraform provider reports the level or levels behind the value. That report is the read-only `sources` block of the `anthropic_beta_claude_tag_slack_channel` data source, with one member for each setting.

```hcl
data "anthropic_beta_claude_tag_slack_channel" "example" {
  id                = "slch_..."
  include_inherited = true
}

output "model_level" {
  value = data.anthropic_beta_claude_tag_slack_channel.example.sources.model
}
```